When the season ends at a ski-resort booking company, a batch script removes the temporary developers from its Claude Console organization and prints "done" whatever happens.

That message proves nothing. An Admin API request that removes access and fails leaves the access in place, so each removal has to be confirmed. In Python, the script should report the result of every call and not hide errors:

```python
import anthropic

client = anthropic.Anthropic()

removed_user = client.organization.users.remove("user_01WxYzAbCdEfGhJkMnPqRsTu")

print(f"id: {removed_user.id}")
```

For a Claude Console organization, run this with an `org:admin` access token in `ANTHROPIC_AUTH_TOKEN` and with `ANTHROPIC_API_KEY` unset, because the SDK sends the API key when both are set.

The end-of-season routine should also delete pending invites that are no longer needed and archive unused workspaces. Member roles and permissions need regular audits during the rest of the year.